A tooling lead is curious which coding tasks prompted her engineers to write to Anthropic about Claude's work, so that she can follow up and improve the team's setup. So far she relies on people mentioning it in standup.

The Compliance API offers a partial view through the `ccr_session_feedback_submitted` activity. It records that a user sent feedback on a Claude Code session to Anthropic along with part of the session's transcript, or with the ID of a model response in it. The `session_id` field, like "cse_01HX...", names the session that the feedback is about.

```
GET /v1/compliance/activities?activity_types[]=ccr_session_feedback_submitted
```

Not every such report produces this activity. She can use the results as leads on which sessions to ask about, but the count is not a full tally, and a session without the activity may still have had feedback sent.